Every time an events coordinator named Sofia tags a message as needing action, she also stars it by hand and sets a phone reminder. She wants the tag alone to do the rest.

The "Workflow Automation Router" example in the email-agent demo (anthropics/claude-agent-sdk-demos) does this. It is a listener, a TypeScript file exporting `config` and `handler`, with id `workflow_router` and `event: "email_labeled"`, so it runs when a label is added to an email. The handler compares the new label with a known value and starts the matching workflow through the `ListenerContext`:

```typescript
export async function handler(
  data: { email: Email, label: string },
  context: ListenerContext
): Promise<void> {
  if (data.label === "action-required") {
    await context.starEmail(data.email.messageId);
    await context.notify(`Action needed: ${data.email.subject}`, {
      priority: "high"
    });
  }
}
```

Adding `action-required` stars the email and raises a high-priority notification. The comparison is an exact match, so any other label passes through with no action.